**Must a florist's app upgrade its model first?**

A florist's ordering app has run on `claude-haiku-4-5-20251001` for a long while. The owner wants to add a reusable package of seasonal substitution rules, and the developer assumes that this means migrating to a 5-series model before anything else.

No migration is needed. The package would be an Agent Skill, a module of instructions, metadata, and optional resources, and six 4-series models support Agent Skills:

* Opus: `claude-opus-4-8`, `claude-opus-4-7`, `claude-opus-4-6`, and `claude-opus-4-5-20251101`
* Sonnet: `claude-sonnet-4-6`
* Haiku: `claude-haiku-4-5-20251001`

The florist's model is on that list. Two of the IDs end in a date, `claude-opus-4-5-20251101` and `claude-haiku-4-5-20251001`, while the other four do not. The developer keeps the current model and, in the Messages API request, lists the Skill's `type` and `skill_id` in `container.skills` and includes the code execution tool.